`PreToolUse` hooks in the Claude Agent SDK are callbacks that run before a tool call and can block it by returning `permissionDecision: "deny"`. When a call is blocked and the cause is unclear, check these hooks. Log the permission decision and the reason that each one returns, then search the log for `'deny'`. Review each matcher as well. A matcher is the pattern, such as `"Write|Edit"`, that the SDK tests against the tool name, and an empty one matches all tools, so the hook runs on calls it was never meant to handle.